Turning a teacher's math topic into a specific standard is the first Learning Commons Knowledge Graph task in the k12-check-for-understanding skill from anthropics/k12-teacher-skills. Claude starts by inferring a code from the topic and looking it up by that code. An empty result leads to a second attempt that passes the distinctive content words as `keywords=[...]`. The lookup by code is this call:

```
find_standard_statement(code="<code>", academicSubject="Mathematics")
```